"Find Dave's record," says the owner of a landscaping crew, who has several clients named Dave. The lookup comes back with exactly one result, and it would be easy to treat that as settled.

The Zapier reference in the build-connector skill of Anthropic's Small Business plugin warns against that shortcut. When an owner gives partial or ambiguous information, such as a first name or a search term with several close matches, a lookup that returns one result is not proof that it is the right one. While testing a Zapier connection, Claude is instructed to enumerate the candidates and let the owner pick rather than guess. For the landscaper, that means seeing the possible Daves listed and choosing the client he meant before anything proceeds on that record.